**Memo to the budget owner: auditing a Claude API latency search**

To: whoever signed off on the spending
Re: finding the money and the cuts in the report

Our measured search weighed many latency changes to the Claude API workload on our eval. The report uses the same skeleton as any latency-optimization report, with two extra sections that matter most for your review.

**"The rules written beforehand."** The decision rules were written down before the sweep began, and this section reproduces them. It also sets the budget you approved for measuring next to what was spent.

**"Combinations by configurations."** A configuration is a choice of model, effort and thinking; a combination is a group of other changes enabled together. Here you can see what was dropped in the first pass, which number it was dropped on, and what was left out.

Money and scope show up in the options table too, which has a row for each lever (candidate change). A lever with status "not tried" may give one of these reasons:

- *out of budget*
- *above your cost limit*
- *not asked for*
- *needs an eval*

The first two refer to different amounts. The budget pays for the measuring, in dollars and time, while the cost limit caps what each task may cost. An "above your cost limit" row shows the price. If you never named a limit and the default applied, the row also tells you that no extra cost was agreed.